Suppose an application sends `speed: "fast"` requests to another model and lists Claude Opus 4.8 as a model to fall back to. That arrangement needed a second look after November 30, 2026, the date on which Claude Opus 4.8 lost fast mode. The thing to inspect is the `speed` setting in the Claude Opus 4.8 fallback entry. Whether the application relies on the SDK middleware or on server-side fallback, the value to use is given in the documentation under Fallback with fast mode.